**A `cleared` activity is the latest thing in my store, but the Security posture endpoint still shows the attestation. Escalate?**

First look for a neighbor in time. Changes made at almost the same time can be stored in either order. So when a stored `attested`, `changed`, `renewed`, or `cleared` Compliance API activity is newer than the `attested_at` of a present attestation, and another activity has almost the same time, the daily check calls it Expected.

With no such second activity, it is a Look into: once the next run that reads the organization shows it again, contact Anthropic support, once. For a combination that fits no other row of the decision table, the verdict is also Look into, and you flag it for review once.